# Design note: moving a tool schema from Zod to Valibot

**Context.** Our service defines Claude tools with the beta helpers of the Anthropic TypeScript SDK. The rest of the codebase is adopting Valibot, and the `get_weather` tool still describes its input with Zod through `betaZodTool`.

**Current definition.** Here `z` is Zod's schema builder.

```ts
import { betaZodTool } from '@anthropic-ai/sdk/helpers/beta/zod';

const weatherTool = betaZodTool({
  name: 'get_weather',
  inputSchema: z.object({
    location: z.string().describe('The city and state, e.g. San Francisco, CA'),
    unit: z.enum(['celsius', 'fahrenheit']).default('fahrenheit'),
  }),
  description: 'Get the current weather in a given location',
  run: async (input) => `Weather for ${input.location} in ${input.unit}`,
});
```

**Decision.** We replace the helper with `betaStandardSchemaTool`. It works with any schema library that implements the Standard Schema specification, a group that includes Valibot, ArkType, Zod and Effect Schema. The `name`, `description` and `run` fields carry over untouched, so only the imports, the helper name and `inputSchema` change.

```ts
import { betaStandardSchemaTool } from '@anthropic-ai/sdk/helpers/beta/standard-schema';
import * as v from 'valibot';
import { toStandardJsonSchema } from '@valibot/to-json-schema';

const weatherTool = betaStandardSchemaTool({
  name: 'get_weather',
  inputSchema: toStandardJsonSchema(
    v.object({
      location: v.pipe(v.string(), v.description('The city and state, e.g. San Francisco, CA')),
      unit: v.optional(v.picklist(['celsius', 'fahrenheit']), 'fahrenheit'),
    }),
  ),
  description: 'Get the current weather in a given location',
  run: async (input) => `Weather for ${input.location} in ${input.unit}`,
});
```

**Mapping.** Zod's `.describe(...)` becomes `v.pipe(v.string(), v.description(...))`. The enum with `.default('fahrenheit')` becomes `v.optional(v.picklist([...]), 'fahrenheit')`. The whole `v.object(...)` is then wrapped in `toStandardJsonSchema`.

**Consequences.** The service takes on two packages, `valibot` and `@valibot/to-json-schema`. Any future tool whose schema does not implement `~standard.jsonSchema` must be given the `jsonSchema` option, a requirement that `betaStandardSchemaTool` shares with `betaStandardSchemaOutputFormat`.